`timeout()` in the Anthropic Rust SDK (in beta) sets how long a Claude API request may run before it times out. Without it, the limit is 10 minutes. The method is available in two places: on the client builder, where it becomes the default for all requests, and on a single call, where it applies to that request only. Both forms take a `Duration`.

```rust
// Every request made by this client:
let client = ClientBuilder::from_env()
    .timeout(Duration::from_mins(1))
    .build()?;
// One request:
let message = client
    .messages()
    .create(params)
    .timeout(Duration::from_secs(20))
    .await?;
```